**Our prompts are about to go through a model migration. Didn't Anthropic give a conference talk on keeping production prompts working through that?**

Yes. Code w/ Claude 2026 San Francisco included a session on how to build and maintain production prompts through model and architecture migration. Its recording is listed on claude.com under the session name "sf-the-prompting-playbook", at https://claude.com/code-with-claude/session/sf-the-prompting-playbook.

The stated topic names both building production prompts and maintaining them, and it pairs architecture migration with model migration. The session page describes the event's recordings as "Keynotes, demos, and conversations with the teams behind Claude," recorded at Code w/ Claude 2026 San Francisco and ready to replay.